**Design note: the executor behind a computer use agent**

Our agent uses Claude's computer toolset, `computer_toolset_20260801`, to fill in forms in a desktop application. The executor is the part of our code that performs what Claude requests.

**Ownership.** Computer use is client-side. Claude sees the desktop in screenshots and asks for mouse and keyboard actions, and we run them. Anthropic handles those screenshots and requests in real time without hosting the desktop or keeping the data.

**Isolation.** The feature requires a sandbox. A dedicated virtual machine qualifies, as does a container with minimal privileges. We chose the container.

**Member tools.** The toolset bundles 17 member tools, and every one is active unless switched off. `zoom` is no exception. Our first executor has no zoom support, so the optional `configs` map disables it:

```json
{"type": "computer_toolset_20260801", "configs": {"zoom": {"enabled": false}}}
```

**Screenshots and coordinates.** The images we return have to be within the model's image limits already, so the executor checks the size before sending. Claude's coordinates refer to pixels of those full screenshots. When we enable `zoom` later, click handling stays the same, because coordinates keep to the full-screenshot space after a zoom too.

**Results.** The executor produces exactly one `tool_result` for each call and places them in the following `user` message. Each result includes `"toolset_name": "computer"`. Calls to `screenshot` get an image back, and so will `zoom` calls once enabled. Members such as `left_click` and `type` are answered with a plain `OK`.